Halfway through planning a database migration on claude.ai, Nkechi learned that her engineering group now works in Claude Desktop on third-party (3P), where the company supplies its own inference provider. Her workaround is to paste the old messages into a fresh chat, a few at a time.

The claude.ai import removes that chore. Once her administrator has turned it on (`claudeAiImport` with `enabled` set to `true`) and she has run the wizard, the conversation appears in the sidebar. She opens it and keeps chatting. On her first message, a **Resume imported session?** prompt appears, and she clicks **Trust and resume**.

Every new reply comes from the inference provider configured for Claude Desktop, not from claude.ai. The import is a one-time copy, so anything she writes on claude.ai later shows up in Claude Desktop only if she imports again.